`OTEL_RESOURCE_INCLUDE_HOST=1` lets you see in Claude Code's OpenTelemetry data which machine each session ran on. It needs Claude Code v2.1.326 or later. Put it under `env` in managed settings or user settings, or set it in the shell you start `claude` from. Project and local settings don't work for this variable; running `/status` in a terminal session shows which variables Claude Code ignored.

```json
{
  "env": {
    "OTEL_RESOURCE_INCLUDE_HOST": "1"
  }
}
```